Model access alone is not enough for a government department that wants to roll Claude out to its teams, according to Anthropic. Four further pieces need setting up: a gateway, cost tracking, managed settings and device rollout. How to set up those four pieces was listed among the things attendees would learn at Anthropic's webinar scheduled for January 20, 2027, titled "Best Practices for Government: Expanding Claude Across Your Department".